**Spotting MCP servers that broke the moderation policy**

Spam, malware, and illegal servers are things a marketplace or other aggregator (a downstream consumer of the MCP Registry) may want out of its index. The registry, currently in preview, has a permissive moderation policy, and a server that violates it might belong to one of those categories. Removal is a choice that aggregators may prefer to make. The typical signal to look for is a `status` field whose value is `"deleted"`.